A finance controller at a packaging plant has been asked to approve maintenance spending and keeps hearing the engineers argue over which machine deserves the money. She wants a shared definition of the worst offender and a list that settles where funds go.

The breakdown-diagnosis skill in the Claude for Manufacturing plugin uses the term "bad actor" for the asset causing the most downtime, and its batch mode produces a ranked list of them. According to the skill, that list is what maintenance managers actually use to decide where to spend. The spending it names takes four forms: a rebuild, a replacement, a PM (preventive maintenance) overhaul, or a spare that nobody currently stocks. With the ranking in hand, the controller and the engineers can discuss which of those four options fits each machine near the top.